Receiving caption and transcription events from the Zoom Meeting SDK on Windows calls for an event listener, and writing one is the first step in the Zoom plugin's captions guide in Anthropic's knowledge-work-plugins repository. The listener is a C++ class that inherits from `ZOOMSDK::IClosedCaptionControllerEvent` and supplies overrides for its virtual callbacks. The guide's example names this class `ClosedCaptionControllerEventListener`, shown here shortened to a single override.

```cpp
class ClosedCaptionControllerEventListener 
    : public ZOOMSDK::IClosedCaptionControllerEvent {
public:
    virtual void onCaptionStatusChanged(bool bEnabled) override;
};
```